**A typo, a weak paragraph and a tone problem**

An HR specialist reviews a handbook draft in Claude Docs. He finds a misspelled name, one muddled paragraph and an overall tone that feels stiff. Describing each fix in chat seems slow.

A Claude artifact (an output such as a doc, deck or design) can be changed in three ways, mixed freely. He edits directly, typing the correct name straight into the doc. He leaves a comment on the exact passage, and Claude makes the change there; comments also attach to an element or a slide. Because this is a doc, @-mentioning Claude in the comment gets a reply explaining what it changed and why. For the tone, he asks in the conversation.

Direct editing and commenting belong to the paid-plan design, deck and doc experiences, on desktop or web.